**Q: I'd love my assistant to know both my calendar and my travel preferences before it plans anything, but they live on different MCP servers. Can it use both, and who fetches them?**

Yes, it can use both. In the Model Context Protocol (MCP), resources are read-only data sources identified by URI, and in a multi-server workflow the user can pick them from different servers. For a trip in June 2027, you might select `calendar://events/2027-06` from a calendar server and `travel://preferences/europe` from a travel server.

The AI application does the fetching. It first reads every selected resource to gather context for the model, such as open dates from the calendar and preferred airlines and hotel types from the preferences. With that context, the model then follows the prompt that you invoked.